A travel-research site uses Claude Fable 5 to browse the web and answer routine lookups. The answers are reliably right, but a few long runs inflate average spend.

An orchestrator strategy, where one model directs the task and delegates work to a worker model, suits routine work with a long cost tail. Anthropic measured it on 10 problems from BrowseComp, a browsing-agent benchmark, that the model reliably solved. A Claude Fable 5 orchestrator with one Claude Sonnet 5 worker averaged $6.45 USD per run against $11.99 USD for Claude Fable 5 alone, about half. The delegated figures carry a measurement band of about 20%, and the 10 problems were ones where the delegated setup was right in all 5 runs.

The developer should trial this pairing on lookups already solved reliably. On the full, harder BrowseComp set, Fable 5 alone was cheaper at matching accuracy.